**Questions and answers about the Merch Maker plugin**

Merch Maker is a Claude marketplace plugin for designing custom merchandise in a chat.

*How does a user change a design?*
The user picks the design options that they like and refines them in plain words. Designs can then be saved to a collection, which is a saved set of chosen designs.

*What happens if a user asks for an item that Merch Maker does not sell?*
According to its listing, the plugin offers only products and designs that it can actually make. Such a request gets a plain answer, and the plugin also presents the closest products that it does sell.

*How many tools does the plugin list?*
It lists 19. A single tool, `account.profile`, sits outside the `shop.` prefix that the remaining 18 share.

*Which tool names mention collections?*
Five do: `shop.collections`, `shop.preview_collection`, `shop.publish_collection`, `shop.unpublish_collection` and `shop.update_collection`.

*Which names mention a cart?*
Two do: `shop.cart` and `shop.update_cart`.

*What are the other `shop.` tools?*
Eleven remain. They are `shop.browse`, `shop.choose_product`, `shop.open_link`, `shop.orders`, `shop.pick_design`, `shop.products`, `shop.proposals`, `shop.propose`, `shop.report_feedback`, `shop.round_status` and `shop.set_destination`. Five collection names, two cart names and these eleven account for all 18 `shop.` tools of Merch Maker.